A marketing agency runs Claude for two internal teams inside one Google Cloud project. The developer gave each team its own workspace, expecting that the video team could not edit the copywriting team's brand-voice instructions. Then a video editor changes them.

The instructions are Agent Skills, reusable packages that Claude loads when relevant, and the platform is Claude Models on Google Cloud (Anthropic managed). There, each Skill belongs to one workspace. Access is a different matter: an IAM role applies to every workspace in the Google Cloud project. Workspaces therefore don't separate who can read, use or manage Skills, and the editor's role reached both.

Separate access requires separate projects. The developer sets up one Google Cloud project per team, keeps each team's Skills in a workspace there, and grants IAM roles only in the matching project.